A database administrator checking on a Redshift statement sees a duration of 3141592653 and briefly assumes the query ran for decades. The unit explains it. According to the Amazon Redshift Data API reference in the redshift plugin of Anthropic's claude-tag-plugins repository, the `Duration` field in a `DescribeStatement` response is in nanoseconds, so that figure is a little over three seconds.

Other fields in the same response need similar care. `ResultRows` is `-1` until the statement finishes. `HasResultSet` is `false` for DDL and DML, meaning statements such as INSERT, UPDATE and CREATE, and in that case there is nothing to fetch. If she wants to tune a slow query, `RedshiftQueryId` cross-references `SYS_QUERY_HISTORY` / `STL_QUERY`.

```json
{"Status": "FINISHED", "Duration": 3141592653, "ResultRows": 1234, "HasResultSet": true, "RedshiftQueryId": 678}
```